**Q: My harness builds a wrapper like `source <snapshot> && eval '<cmd>'` and hands that to the Anthropic Sandbox Runtime. How do I get violations to report the real command?**

A: Pass `commandText` alongside `commandId`, the per-invocation id that violations are stored under. It is meant for cases where the string you execute through `wrapWithSandbox` differs from the command the invocation represents:

```typescript
const wrapped = await SandboxManager.wrapWithSandbox(
  assembledCommand, // what actually runs
  undefined,
  undefined,
  undefined,
  { commandId: invocationId, commandText: rawCommand },
)
```

The Anthropic Sandbox Runtime uses `commandText` in two places. It is the text that `ignoreViolations` command patterns are matched against, and it is what each violation reports as its `command`. For your wrapper, `rawCommand` would be the `<cmd>` part.